Fallback credit's beta headers on Google Cloud depend on who manages the offering.

| Offering | Header options |
| --- | --- |
| Claude Models on Google Cloud (Anthropic managed) | `fallback-credit-2026-07-01`, `fallback-credit-2026-06-01`, `server-side-fallback-2026-07-01` or `server-side-fallback-2026-06-01` |
| Claude Models on Google Cloud (Google managed) | `fallback-credit-2026-07-01` or `fallback-credit-2026-06-01` |

One header from the matching row is needed. Both offerings have the feature in beta on the Messages API, where it lowers the price of retrying a refused request on another model.